Before asking a colleague about an agent run, you need to know which colleague kicked it off. The Claude Console records this for Claude Managed Agents (beta) sessions, and no code is needed to see it. Go to the Sessions page at `platform.claude.com/sessions`, find the row for the session in question, and read its **Created by** column.